Temporary build folders pile up on Owen's laptop after each Claude Code session, and he deletes them by hand on Fridays. He would also like a goodbye message confirming that they're gone.

The cleanup belongs in a `SessionEnd` hook, a handler Claude Code runs when a session ends. It suits cleanup tasks, logging session statistics and saving session state:

```json
{
  "hooks": {
    "SessionEnd": [
      {
        "matcher": "prompt_input_exit",
        "hooks": [
          { "type": "command", "command": "rm -rf /tmp/owen-builds" }
        ]
      }
    ]
  }
}
```

This matcher covers exits made while the prompt input was visible. The goodbye message won't work through JSON, because Claude Code discards this event's JSON output fields, `systemMessage` included. `SessionEnd` has no decision control, so the hook can't stop the session from terminating. The default timeout is 1.5 seconds.